Patent abstracts are the input to a PHP research tool that reaches Claude through a provider lacking server-side support for refusal fallbacks. The developer still wants a declined abstract to be tried again on a second model and is sketching a wrapper class to do it.

The Anthropic PHP SDK can perform that retry itself for `->beta->messages` calls. The client is given a `RefusalFallbackMiddleware`, from `Anthropic\Lib\Middleware`, through this argument:

```php
requestOptions: ['middleware' => [new RefusalFallbackMiddleware([['model' => 'claude-opus-4-8']])]]
```

The `model` value must be written as that provider's ID for the model, so `claude-opus-4-8` may need adjusting. Requests also pass one `new BetaFallbackState()` per conversation as `requestOptions: ['fallbackState' => $state]`. Two clients are excluded: on `MantleClient` (Amazon Bedrock) and `Foundry\Client` (Microsoft Foundry), the developer writes the retry by hand.